A fund administrator's contact sheet has addresses in mixed upper and lower case, client names with accented letters, and tag cells typed with stray spaces. She wonders which of these will be altered on upload.

The tres-import-contacts skill in the TRES Finance plugin for Claude Code leaves the first two alone. It passes addresses to `setCustomAccountName`, the mutation that sets a contact name, in their original case without normalizing them, because the mutation accepts addresses as-is. Special characters in names also pass through unchanged, because TRES handles unicode in labels.

Tags do get cleaned up. The skill trims extra spaces around comma-separated tags, so a cell containing `" Exchange , Custodian "` becomes `["Exchange", "Custodian"]`. She therefore has no need to change the case of addresses, strip accents or tidy tag spacing before the import.